**Q: We've got a bunch of projects in Claude already, and half my team works from their phones. I assumed the new Projects beta is desktop-only and replaces what we've built. Is that so?**

Neither assumption holds. According to Anthropic's Claude changelog entry of November 30, 2026, the new Projects, in which Claude runs related work as parallel threads, works on web, desktop, and mobile for eligible organizations. Your existing projects stay. The beta is on Team and Enterprise plans, and eligibility is a condition, so check the admin Help Center article, which covers both eligibility and setup.